**TypeScript Agent SDK: "executable exists but failed to launch" vs "Failed to spawn Claude Code process". Same thing?**

No. Both are launch failures, but they tell you different amounts.

`Claude Code executable at <path> exists but failed to launch` narrows the problem to two possibilities. Either the script at the path you configured cannot run, or the directory you passed in the `cwd` option does not exist. Check both.

`Failed to spawn Claude Code process: <detail>` is the catch-all in the TypeScript Claude Agent SDK. It covers any launch failure that isn't one of the two "exists but failed to launch" messages, which are the executable message above and its counterpart `Claude Code native binary at <path> exists but failed to launch`.